For every SDK and `ant` CLI call in one shell to carry your Claude Console admin token, whichever profile happens to be active, two environment changes are needed. First clear the API key with `unset ANTHROPIC_API_KEY`, since a key in that variable is used in place of the token. Then, after signing in under the `admin` profile with the `org:admin` scope, export the token into `ANTHROPIC_AUTH_TOKEN`:

```bash
export ANTHROPIC_AUTH_TOKEN=$(ant auth print-credentials --profile admin --access-token)
```